A ticket-resale marketplace has AKS services in several languages calling the Claude API. Each team wrote its own code to post a Microsoft Entra token to Anthropic, cache the result, and renew it before expiry.

The Anthropic SDKs replace that code for Workload Identity Federation. Once the identity token option is supplied, the SDK runs the `POST /v1/oauth/token` exchange of the Entra token for an Anthropic access token, along with the refresh loop. The option's name varies by language:

- Python: `identity_token_provider`
- TypeScript: `identityTokenProvider`
- PHP: `identityProvider`
- C#: `IdentityTokenProvider`
- Go: `option.WithFederationTokenProvider()`
- Java: `IdentityTokenConfig`
- Rust: `.identity_token()`

Where the option accepts a token provider, the SDK invokes it again on every refresh. The services still obtain the Entra token themselves, from Entra's token endpoint or the Azure Identity client library.